While tidying a test workspace, the developer of a garden-planning assistant finds conversations from agent jobs that ended weeks ago. She had assumed that each record disappeared once her server was told the job was over.

In Claude Managed Agents, a session is a stateful resource, and its transcript persists until someone deletes it. Receiving a webhook notification about a session does not remove anything. To get rid of the old test transcripts, she deletes them herself.

The retention status matches this. Managed Agents, webhooks included, is not eligible for zero data retention (ZDR). The single exception is self-hosted Managed Agents under Legacy ZDR. Webhooks are a beta feature on the Claude API and Claude Platform on AWS, with the beta header `managed-agents-2026-04-01`.